# Porting guide: deployment management code from Python to other SDKs

Teams that prototype Claude Managed Agents scheduled deployments (beta) in Python and then move to another SDK need to translate a few names and one awkward value: null. A scheduled deployment starts agent sessions on a cron schedule, and its optional `budget` caps the spending of each session it starts.

**Clearing the budget.** The Python original is:

```python
client.beta.deployments.update(deployment.id, budget=None)
```

On the wire this is `"budget": null`. The equivalents are:

| SDK or tool | Syntax |
|---|---|
| TypeScript | `budget: null` |
| Ruby | `budget: nil` |
| C# | `Budget = null` |
| Go | `Budget: param.NullStruct[anthropic.BetaManagedAgentsBudgetLimitParam]()` |
| Java | `.budget(Optional.empty())` |
| PHP | `requestOptions: ['extraBodyParams' => ['budget' => null]]` |
| Rust | `.budget(Nullable::Null)` |
| CLI | `--budget null` |

Clearing is reversible on a deployment, which accepts a new budget later. Sessions differ: once a session's budget is removed, it cannot be set again.

**Switching off async tools.** The null pattern does not carry over to `async_tools` (`asyncTools` in Java and PHP, `AsyncTools` in C# and Go). A request with `null` in that field is rejected with a 400 error. The off value is `{"type": "disabled"}`. Every session takes a copy of the setting when it starts, so the switch is effective from the next run onward.

**Finding the session.** Each trigger attempt leaves a deployment run record, and a successful one holds the ID of the active session it produced. Python reads `session_id`, Java `sessionId`, PHP `sessionID`, and C# and Go `SessionID`. To follow that session further, ported code tracks its session events through the event stream or webhooks.